`default_installation_preference` is a field of plugin marketplace objects in the Plugins API for Claude Enterprise organizations. On an organization marketplace it holds the organization-wide setting given to every Plugin in that marketplace that has no setting of its own. The named values are `required`, `auto_install`, `available` and `not_available`, and a value the API doesn't yet name is returned as stored. On a member's personal plugin marketplace the field is null.